**Q: My script validates an external key config with the Claude API and treats HTTP 200 as a pass. A 200 means that the key is good, doesn't it?**

It does not. Validate External Key, one of the Claude API's beta organization endpoints, returns HTTP 200 for both outcomes, success and failure:

```
POST /v1/organizations/external_keys/{external_key_id}/validate
```

The 200 tells you that the validation operation completed. Whether the key works is reported in the `status` field of the response. A value of `"success"` means that the encrypt/decrypt roundtrip against the customer's KMS (key management service) succeeded, while `"failure"` means that it failed or timed out. Change the script to check `status`, and read the `error` field on failure.